**`find`: query in, tagged elements out**

`find` accepts a `query` written in natural language and an optional `tab_id`:

```json
{ "query": "add to cart button" }
```

It returns as many as 20 elements matching the description, formatted the way `read_page` formats its accessibility tree, with each element tagged by a reference such as `[ref_2]`. `find` is one of the page-reading members of the Claude API's browser use tool, `browser_toolset_20260801`. Your application implements the lookup in its own browser and applies the 20-match limit, a convention that is stated to Claude and not enforced by the API.